**A support bot that trims history and survives restarts**

Imagine a support bot on Claude Haiku 5.5 that truncates old turns and reloads chats from storage after a restart, but never adds tools mid-session. Because this model has preserved thinking, rewriting earlier content costs the reasoning that follows. When recording Claude API requests to diagnose that, the team should include one chat that runs until truncation or compaction starts and one chat resumed from storage or after a restart. The third recommended capture type, a plugin or tool connected partway through, applies only to products offering that.